**`GET /tasks` in the Asana REST API**

`GET /tasks` returns multiple Asana tasks and requires one of four scopes: `project`, `tag`, `section`, or `assignee` together with `workspace`. It optionally takes `completed_since`, `modified_since` and `opt_fields`. In the asana-api skill of Anthropic's asana plugin (anthropics/claude-tag-plugins), the script `scripts/asana_tasks.sh` drives this endpoint.

```
required: project OR tag OR section OR (assignee + workspace)
optional: completed_since, modified_since, opt_fields
```